# Worked Example: Winding Down Queues with the Zoom Contact Center API

Suppose a developer is retiring several Zoom Contact Center queues that were batch-created with a template through POST `/contact_center/queues/batch`. The template can be found with GET `/contact_center/queue_templates` or fetched by ID with GET `/contact_center/queue_templates/{queueTemplateId}` (`getQueueTemplate`). The endpoints come from the partner-built Zoom plugin's reference (anthropics/knowledge-work-plugins), with operation IDs in parentheses. The order is the developer's choice.

Supervisors come first. GET `/contact_center/queues/{queueId}/supervisors` (`getQueueSupervisors`) lists them, and each is unassigned with DELETE `/contact_center/queues/{queueId}/supervisors/{userId}` (`deleteQueueSupervisor`). POST on the collection path (`assignQueueSupervisors`) is the call that assigns supervisors.

Teams can be unassigned together. DELETE `/contact_center/queues/{queueId}/teams` (`batchDeleteQueueTeams`) unassigns multiple teams, undoing what POST on that path (`assignQueueTeams`) does. For one team, the call is DELETE `/contact_center/queues/{queueId}/teams/{teamId}` (`deleteQueueTeam`).

Scheduled callbacks sit under `/contact_center/queues/{queueId}/scheduled_callbacks/`. The developer stops sending POST to `events`, which schedules a callback, and GET to `supportive_slots`, which lists availability. DELETE on `attendees/{attendeeId}` removes an attendee from a scheduled callback event.

Recordings are reviewed with GET `/contact_center/queues/{queueId}/recordings` (`listQueueRecordings`) and deleted with DELETE on that path (`deleteQueueRecordings`). The per-engagement equivalents are `listEngagementRecordings` and `deleteEngagementRecordings` at `/contact_center/engagements/{engagementId}/recordings`.

The last call batch-deletes the queues:

```
DELETE /contact_center/queues/batch
```